**What status does a batch show after I cancel it?**

*I'm writing a log line after cancelling a Claude Message Batch in Go. I assumed the call only gives me an error and that the status would be "canceled". Is that right?*

Both assumptions need adjusting. In the Claude Go SDK, `client.Messages.Batches.Cancel` hands back two values, the batch object and an error, and the `ProcessingStatus` on that returned batch is `"canceling"`:

```go
canceled, err := client.Messages.Batches.Cancel(ctx, batch.ID, anthropic.MessageBatchCancelParams{})
if err != nil {
    log.Fatal(err)
}
fmt.Println(canceled.ProcessingStatus) // "canceling"
```

Check the error first, then read the status straight from the returned object for your log line. If any code compares that field right after the cancel call, the string to expect is `"canceling"`.